**Reusing a feedback analysis process in Claude with a skill**

*I run this analysis regularly, and I keep re-explaining my sources and my preferred layout. Is there a way to save the whole process?*

Turn it into a skill. A skill in Claude is a reusable bundle of your instructions, templates and preferences, so it removes repetitive explanations and keeps outputs consistent for tasks you do regularly. Once you have refined the workflow, Claude can help you build the skill:

```
Help me create a skill for analyzing user feedback. I want to capture where I pull data from, my analysis methodology, and the output structure I prefer—so I can reuse this process without re-explaining it every time.
```

The three things to capture are the data sources, the methodology and the output structure.